**Which number shows undiscounted Claude pricing?**

To see usage valued at list prices, read `list_amount`; to see it after your discounts, read `amount`. Credits have not been deducted from the discounted figure. Both come back on every row of the cost endpoint, `GET /v1/organizations/analytics/cost`, in Claude Platform's Usage and Cost Analytics API (beta). A request that names no sort order is ranked by the discounted figure, so a list-price ranking requires `order_by=list_amount`, and a chronological arrangement requires `order_by=time`.